A freelance developer named Tomás is building a tutoring chatbot on the Claude API for a language school. One request in a long lesson missed the prompt cache, and he wants the API itself to tell him why, but he does not know what to add to his call.

Two additions switch on cache diagnostics, the Claude API feature that Anthropic announced on May 13, 2026, for explaining prompt cache misses. First, he passes `diagnostics.previous_message_id` on his Messages request. Second, he sends the `cache-diagnosis-2026-04-07` header with that request. The header is needed because cache diagnostics is in public beta. Once both are in place, the API reports what changed from the previous turn and how many tokens missed the cache.